# Choosing a Claude model by measurement

Anthropic's Claude models differ in capability, speed, and cost, and it is tempting to pick one on instinct or on a colleague's word. Published comparisons do not settle the question either, because none of them has ever seen your specific prompt. The way to choose is to measure how often each model gets your task right, and only after that to look at prices.

The measuring tool is an **eval**: a set of cases that every candidate model is run on. A **case** pairs one input that the prompt will see with the answer expected back. A person writes that answer by reading the input, before any model runs. Each run then receives a score for how many cases the model got right.

Claude Academy teaches the selection as five steps:

1. Decide how accurate a model must be.
2. Score each model on the same cases.
3. Work out what one call costs.
4. Compare models by what each completed task costs.
5. Pick the model with the accuracy you need at the lowest cost.

The first step produces the **accuracy floor**, the share of cases a model has to get right before you would ship it. It is fixed before any cost is examined. Buying a ladder to reach the top of a wall works the same way: you find out the wall's height first, since a ladder that is too short is useless at any price. Among the ladders that reach, you buy the cheapest, and a taller wall justifies a longer ladder even though it costs more.